# Worked Example: From a Folder of Text to an Answer with Claude and LlamaIndex

Suppose a folder named `data/paul_graham` holds a Paul Graham essay, and you want to ask a question about it. Ravi Theja's Claude Cookbook notebook "RAG pipeline with LlamaIndex," published March 1, 2024, solves this with a basic retrieval-augmented generation (RAG) pipeline for document retrieval and question answering. The Python below assumes that Claude Opus 5.5, an embedding model and a chunk size are already registered on LlamaIndex's `Settings` object.

Two classes are needed, both from `llama_index.core`:

```python
from llama_index.core import (
    SimpleDirectoryReader,
    VectorStoreIndex,
)
```

Loading comes first. `SimpleDirectoryReader` takes the folder path, and `load_data()` returns the documents:

```python
documents = SimpleDirectoryReader("./data/paul_graham").load_data()
```

Those documents go into a vector index through the `from_documents` method:

```python
index = VectorStoreIndex.from_documents(
    documents,
)
```

The index then yields a query engine, the object that accepts questions. The notebook passes one argument, `similarity_top_k`, with a value of 3:

```python
query_engine = index.as_query_engine(similarity_top_k=3)
```

What remains is to ask the question and print the result:

```python
response = query_engine.query("What did author do growing up?")
print(response)
```

The notebook's sample response begins: "Based on the information provided, the author worked on two main things outside of school before college: writing and programming." It continues with details from the essay, mentioning the author's early short stories and his difficulty figuring out what to do with an IBM 1401 computer given the limited inputs available.